**Q: I've never written a managed wrapper for a native C++ library. How should I set up the project, and how do I make sure native objects get freed?**

The wrapper checklist in the UI Integration Guide for Zoom Video SDK Windows, from the partner-built Zoom plugin in Anthropic's knowledge-work-plugins repository, is written for wrapping any native C++ library. It asks for a C++/CLI Class Library project with `/clr` enabled. Native includes belong in `.cpp` files only, and the `.h` headers use `void*` in their place. For lifecycle, the checklist calls for both a destructor (`~`), which runs on `Dispose()` or at the end of a `using` statement, and a finalizer (`!`), which the garbage collector calls if `Dispose` wasn't called. During cleanup, delete native objects in reverse order of creation.